A labor relations manager needed to know how federal agencies had treated a workplace dispute like the one on his desk, and whether any court opinions or regulations also applied. He wondered if one search tool in Claude could reach all of those kinds of material. Paxton Legal Research, a connector listed in the Claude marketplace, lets Claude search U.S. statutes, regulations, rules and case law, along with indexed EEOC and NLRB decisions. The word "indexed" matters: the agency coverage is the set of EEOC and NLRB decisions that have been indexed. He could ask Claude about the statute, the regulations under it, court cases and agency decisions in one place. Paxton notes that search results do not establish that an authority is controlling, current, or sufficient for a legal proposition.